A 400 error shows up in a tax preparation assistant right when a long document import reports its outcome. Shortly before, a cleanup step had withdrawn most tools as the session reached its review stage, and the wait tool was among them.

The import is an async tool call. The Claude Messages API requires that, in any request with a running result (the call is still in progress) or a late result (sent after the call's first result), the wait tool is available after the last message. Otherwise the request returns a 400 error.

The cleanup uses mid-conversation tool changes, a beta feature in which a `tool_removal` block withdraws a tool. The fix is to exclude the wait tool from that cleanup whenever `messages` holds a running or late result. Custom tools such as the importer can be withdrawn, and their calls still accept late results.